Helping enterprise buyers identify the right firms to put Claude to work inside their business is the purpose of the Services Track that Anthropic introduced in June 2026. It came after a March 2026 launch that was paired with a $100 million investment and that Anthropic tied to its stated goal of leading AI enablement. That March launch was the Claude Partner Network.